The `description` field in an Agent Skill's `SKILL.md` frontmatter is the main thing an agent reads when deciding whether to load that skill for a task. After an optimization loop has produced several candidate descriptions and the best one has been selected by its validation pass rate, the first step in applying the result is to update this field with the winning text. Checking the length and confirming that the skill triggers correctly both come afterward.

```yaml
description: Process CSV files.
```

A line like the one above is what gets replaced.